**Decision guide: which layer handles which interruption in a long Messages API run**

An agentic search benchmark written with the Anthropic Python SDK, such as the Claude Cookbook's harness for `claude-sonnet-5-5`, meets several kinds of interruption. Each one belongs to a different part of the program.

| What happened | Handled by | Action |
|---|---|---|
| Connection error, or a 408, 409, 429 or ≥500 response | SDK | Automatic retry with exponential backoff |
| `stop_reason` is `pause_turn` or `max_tokens` | Turn loop | Call the API again |
| `stop_reason` is `end_turn` | Turn loop | Join the text blocks into the final answer |
| Any other stop reason, or `max_turns` (default 100) used up | Turn loop | Raise `RuntimeError` |
| A refusal or an unrecoverable error | Per-question try/except | Score zero and continue |
| `too_many_requests` in a tool result | Neither the SDK nor an exception handler | Inspect the response content |

**Transport failures.** The SDK also follows the `Retry-After` header sent with rate-limit responses. It retries twice unless told otherwise. For a full benchmark the harness builds its client with `max_retries=20`, so that a passing overload doesn't turn a question into a zero.

**Stop reasons.** A `pause_turn` is a checkpoint that the API returns after running server-side tools, so it means the work is still in progress. A `stop_reason="refusal"` falls outside the reasons that the loop accepts and raises an error. Wrapping each question's call in try/except confines the loss to that question.

**Tool throttling.** Server tools have rate limits of their own, apart from the model's token limits. Running out of them raises no API error, because the failure is reported as a tool-result error inside the response. In this harness Claude usually tries again from within the sandbox.